# Frequently asked: "Where did that go?" in Claude Code 2.1.257

Version 2.1.257 of Claude Code (September 1, 2026) moved, renamed, or removed several familiar controls.

**Why don't the plain arrow keys browse my `/btw` history?**
Browsing of side questions moved from `←`/`→` to `Shift+←`/`Shift+→`. The bracket keys `[` and `]` do the same job. Either pair steps through recent side questions and back to the live answer.

**What happened to Ctrl+E on permission prompts?**
The command explanation it showed on Bash and PowerShell permission prompts was removed.

**The VS Code extension has no "Delete session". How do I clear one away?**
The action became "Archive session". Archived sessions collect in a collapsible "Archived sessions" group at the bottom of the list, and an Unarchive action brings one back.

**Where are slash commands in the VS Code action menu?**
They moved into a "Slash commands" dialog that can be filtered. The same release added output style selection, custom styles included, to the command menu, and placed a model pill in the input footer whose picker has an Effort row and a "More models" page.

**Can the clock use another format?**
Yes. `timeFormat` (labelled "Time format") and `timeZone` were added for the turn-end clock and transcript-view timestamps, with a choice of 12-hour, 24-hour, 24-hour UTC, or a strftime pattern.

**Why does resuming in the background no longer give me a new session?**
`claude --resume <session-id> --bg` was changed to carry on under the session's own ID when nothing is running it. It had been starting a copy silently; any copy is now announced.